**How to turn on Managed authorization for a Claude connector**

Admins on Claude's Team and Enterprise plans follow these steps to set up Enterprise-managed auth, which gives members a connector without individual authentication.

1. Open Organization settings > Connectors and select the connector.
2. On the Configuration tab, click "Set up" next to Managed authorization.
3. On the **Connect** step, choose an Identity source: IdP-managed (generally available) or Claude-issued (beta). For IdP-managed, which uses your identity provider (IdP):
   - Confirm your identity provider connection.
   - Follow the setup guide to configure Enterprise-managed auth for this connector in the identity provider, and to enable managed auth in the connector's own admin settings.
   - Click "Run test" to confirm that the connection works.
4. On the **Roles** step, select who gets the connector automatically. The built-in roles appear as a single option, "User, Admin, Owner, Primary owner", and are selected as a group. Custom roles are selected one at a time.
5. On the **Scopes** step, choose the permissions Claude can request when members connect. Your choice covers every role you selected. If one role needs less, narrow its permissions on that role's Connectors tab instead.
6. Click "Save & turn on."

To check the result, look at the connector's Configuration tab, which now displays the current state. Applied roles lists the roles that connect through managed authorization, and Scopes shows what has been granted.

Note that step 3 involves work outside Claude. For IdP-managed auth, both the identity provider and the connector's admin settings need changes, so make those before running the test.